Each morning, a sales director walks the dog and then spends twenty minutes opening her inbox, calendar, and team chat one after another to see what she missed. She would rather hear it all during the walk.

Claude's voice mode, its spoken conversation feature, can do this because Claude can use web search and the tools she has connected, like Gmail, Google Calendar, Google Docs, and Slack, during a voice conversation. She can ask Claude aloud to catch her up on email, check her calendar before a meeting, or summarize a thread.

Connected tools work as they do in text chat and follow her plan's rules: the Free plan allows one connected tool, and paid plans allow more. Not every result can be shown on screen in voice mode, and using several tools at once can add a short delay.